**Decision Guide: Query, Schema or Connection Work in the MongoDB Atlas (Managed MCP) Plugin**

Four skills in MongoDB Atlas (Managed MCP), a Claude marketplace plugin for MongoDB Atlas clusters, deal with how an application stores and reaches its data. Their descriptions point each one at a different kind of request.

**Is the goal to produce a query from a plain-language request?** That is the work of `mongodb-natural-language-querying`. It turns natural language into `find` queries or aggregation pipelines, drawing on the collection's schema context and on sample documents. What it generates is read-only.

**Is the user asking about speed or indexes?** The matching skill is `mongodb-query-optimizer`, which helps with query optimization and indexing. Its description sets a limit: "Use only when the user asks for optimization or performance." Sample questions it lists include "How do I optimize this query?", "How do I index this?" and "Why is this query slow?"

**Does the problem come from the data model?** Performance issues caused by schema problems fall under `mongodb-schema-design`, which covers MongoDB schema design patterns and anti-patterns. The same skill applies when designing data models, reviewing schemas, or migrating from SQL.

**Is the question about how the client connects?** For pools, timeouts and connection patterns, the skill is `mongodb-connection`. It optimizes MongoDB client connection configuration for any supported driver language.

A complaint about performance can therefore lead to more than one skill. A question about a slow query or an index matches `mongodb-query-optimizer`, while trouble traced to the schema matches `mongodb-schema-design`.